# Code review: a background compaction loop in Python

This change adds background compaction, a Messages API beta in which a summary request runs alongside the conversation, to a chat application that uses the Anthropic Python SDK, the Claude API, and Claude Opus 5.6.

```python
sent = len(history)
pending = executor.submit(
    client.beta.messages.create,
    model="claude-opus-5-6",
    max_tokens=16000,
    system=SYSTEM,
    betas=["compact-2026-09-04"],
    messages=history.copy(),
    compaction={"type": "summarize"},
)

# At the top of a later turn
if pending is not None and pending.done():
    summary = pending.result()
    history[:sent] = [{"role": "assistant", "content": summary.content}]
    pending = None
```

**Beta value: approved.** `compact-2026-09-04` is the required header. Headers of this kind unlock experimental features and new model capabilities ahead of their arrival in the standard API.

**Missing check: must fix.** The swap runs whatever the response holds. As in the regular compaction loop, a response without a compaction block has to leave the history as it was:

```python
if pending is not None and pending.done():
    summary = pending.result()
    if summary.stop_reason == "compaction":
        history[:sent] = [{"role": "assistant", "content": summary.content}]
    pending = None
```

Keeping `pending = None` outside the inner `if` is deliberate. After a response with no summary nothing is in flight, so a new compaction request may begin.

**Thinking blocks: please verify.** Messages after index `sent` arrived during summarization and count as kept turns. If the application passes thinking blocks back to a model with preserved thinking, their thinking remains valid only as long as the conditions for kept thinking are met. Sending the swapped history on the first request after the block arrives is part of keeping it valid, so the check belongs before each turn's request.